**A dialog appears in the middle of a task**

Halfway through creating a release ticket, Ben's Claude Code terminal opens a dialog asking which project the ticket belongs to. He never configured such a thing, and he wonders whether teammates must switch something on to see it too.

What Ben sees is elicitation, a feature of the Model Context Protocol (MCP), the open source standard that connects Claude Code to external tools. With elicitation, an MCP server requests structured input from the user mid-task when it needs information that it can't get on its own. Claude Code displays an interactive dialog in the terminal and passes the response back to the server.

Neither Ben nor his teammates need any configuration, because elicitation dialogs appear automatically when a server requests them. He answers the dialog, and Claude Code hands his response to the ticketing server.